**Restricting which sites a web search draws from**

*I'm pretty new to the Python Agent SDK. My agent searches the web, and I'd love for results to come from just a couple of sites, or at least never from certain ones. Does the search tool understand that?*

It does. The built-in `WebSearch` tool takes a `query` string and two optional lists of strings that filter by domain. With `allowed_domains`, results come only from the domains in the list. With `blocked_domains`, the listed domains never show up in the results. Either list can be left out. An input that limits a search to one site looks like this:

```python
{
    "query": "asyncio task cancellation",
    "allowed_domains": ["docs.python.org"],
}
```